**Set-aside rules S3 and S4 in the daily Security posture check**

Rules S3 and S4 remove items that the Compliance API's daily check of stored attestation activities against current results cannot compare. S3 applies when a stored activity's control has no entry in the Security posture endpoint response: report the control as not in the response, never as Passed (`passed`). S4 skips an entry whose `status` is `descriptive`, `not_applicable`, or `not_evaluated`. A run showing `not_evaluated` does not count for that control.